**Worked example: a drug protocol interrupted halfway**

A protocol writer is using the Clinical Trial Protocol skill, a Claude Code skill from the Claude for Healthcare plugin in anthropics/healthcare, to draft a preliminary phase 3 drug protocol. Before starting, she made sure that its requirements were met: `scipy` and `numpy` in Python for calculating sample size, the ClinicalTrials.gov MCP (Model Context Protocol) server for looking up similar trials, and WebSearch for FDA guidance documents.

After the opening intake and research steps, the skill completes step 2, Foundation. The file `02_protocol_foundation.md` now holds sections 1-6: summary, objectives, design and population. Step 3, Intervention, adds `03_protocol_intervention.md`, containing sections 7-8 on administration and dose modifications. At this point her session is interrupted.

She does not have to start over. The skill's architecture is modular and waypoint-based, and an interrupted workflow can resume from any step. The same modular approach keeps protocol development within output token limits.

Two steps are left when she returns:

| Step | Name | Work | File |
|---|---|---|---|
| 4 | Operations | Sections 9-12: assessments, statistics, regulatory | `04_protocol_operations.md` |
| 5 | Concatenate | All sections joined into the final protocol | `protocol_complete.md` |

She resumes at step 4, which supplies the last four of the twelve sections. Step 5 then combines sections 1-6, 7-8 and 9-12 into `protocol_complete.md`. That file is still a preliminary protocol, with no official FDA or institutional review board (IRB) determination or approval behind it.